**A conversation between two engineers about where to put the logging**

Mara and Tomás maintain a Claude API service on Claude Mythos 5.1. The model has preserved thinking, so the API checks each replayed `thinking` block against the `system` prompt, `tools` and messages that came before it.

**Tomás:** I wrapped the `/v1/messages` call with logging for prefix mismatches. Is that sufficient?

**Mara:** Not for us. We call `/v1/messages/count_tokens` ahead of every request, and it performs the same check. With `prefix_mismatch_behavior` at "error", the 400 shows up at the count, before your wrapper runs.

**Tomás:** Then I could log only the count call.

**Mara:** It can't supply everything. It never returns `input_transformations`, the array that reports dropped blocks. In "drop_block" mode it returns 200 and leaves the block out of the number. It can tell us that something broke and where, but not how many blocks we lost.

**Tomás:** What goes into each record?

**Mara:** The conversation id, the turn index, the request id and the number of thinking blocks we replayed. Add every `input_transformations` entry, the HTTP status and, for a 400, the error text. Keep the `anthropic-thinking-prefix-mismatch` header when we get one.

**Tomás:** We don't always get it?

**Mara:** No. It is unpublished, it may change or stop without notice, and streamed responses can miss it. Its absence means no diagnosis, which is different from no break. So the last field is our own digest, with hashes of the canonical `system`, the name-keyed `tools` and the `messages` up to each replayed block.

**Tomás:** Is this for the test replays only?

**Mara:** The `drop_block_probe.py` script records all of it during tests, and production telemetry should record the same set.